Which description of data handling applies to a Claude user depends on whether the product is consumer or commercial. Someone running Claude Code from a Pro account is using a consumer product, as is anyone on Claude Free, Pro, Max or Ultra, and Anthropic covers those products in separate consumer material. A member of an organization's Team or Enterprise plan is on Claude for Work, which Anthropic classes as commercial along with the Anthropic API.